To review every call to one built-in tool while letting another run freely, a Claude Managed Agents (beta) agent gives each tool its own setting: `always_ask` for the first and `always_allow` for the second. Your client responds to paused calls by sending `user.tool_confirmation` events. A third value, `auto`, hands evaluation to the server, so calls judged safe never reach your client. Claude Agent SDK projects used `permission_mode` and `can_use_tool` for this (`permissionMode` and `canUseTool` in TypeScript). The replacement field is `permission_policy` (`permissionPolicy` in Java and PHP, `PermissionPolicy` in C# and Go).